Priya runs IT for a design agency and keeps a spreadsheet of her organization's Claude settings, comparing it by hand every Friday to spot what moved. The Claude Compliance API already records these changes. Calling `GET /v1/compliance/activities` returns a paginated activity feed, and a settings change appears there as a `ClaudeOrganizationSettingsUpdated` activity. That activity holds an `updates` array with one entry per changed setting. In each entry, `type` names the setting, `previous_value` is its value immediately before the change, and `current_value` is its value immediately after:

```json
{"type": "chat_enabled", "previous_value": false, "current_value": true}
```

Both value fields are optional and can be null, so Priya's script has to cope with a missing or null value. It should also keep paging until `has_more` is `false`, because a page can hold fewer than `limit` activities while more remain.